Exporting motor carrier records in bulk, or getting a list of all carriers, is not possible with FlitIQ's data inside Claude, because neither operation is provided. Lookups work on a per-carrier basis only. This restriction is stated in the Claude marketplace listing for the plugin FlitIQ — FMCSA Carrier Intelligence.